Before any table details, a domain reference file in Anthropic's Data Analyst plugin gives the reader three things: a 2-3 sentence summary of the domain and its key concepts, a clarification of ambiguous terms, and the filters to apply always. The filters appear under the line "For [domain] queries, always:" in this form:

```sql
WHERE [STANDARD_FILTER_1]
  AND [STANDARD_FILTER_2]
```

These parts are headed Business Context, Entity Clarification and Standard Filters, and together they make up Quick Reference in the data-context-extractor skill's Domain Reference File Template.